**Worked example: a Reel for a ceramic mug**

Suppose a small pottery shop wants an Instagram Reel about a new mug and uses Instagram Reels Skills - Automations.app, a plugin from the Claude marketplace. The shop and the order of steps are illustrative. The skill descriptions follow the plugin's listing.

1. **Find concepts.** The shop gives the mug as input to `reels-concept-angles`, which can start from a product, an audience insight or an editorial brief. The skill returns distinct concepts, and each one carries a visible payoff, proof and production constraints.

2. **Plan a comparison.** Two hooks seem promising, so the shop turns to `reels-creative-experiment`. This skill plans a bounded comparison of hooks, pacing, format or CTA (call to action). It uses matched evidence and pre-agreed decision rules, which means the shop settles how it will judge the two hooks before it looks at outcomes.

3. **Check comprehension.** With `reels-accessible-audio-text`, the shop has its captions, overlays, narration, sound mix and rights reviewed. The purpose of the review is a Reel that stays understandable when it is watched on a small screen or with the sound muted.

4. **Brief the editor.** Once the script is approved, `reels-editor-handoff` compiles it with the shot list, assets, captions, sound, exports and acceptance tests. The result is a practical editing handoff that the shop can pass to whoever cuts the video.